**Q: Am I right that TinyFish can work inside sites where I'm already signed in, not only public pages?**

Yes. The TinyFish plugin for Claude has a component for exactly this, called `tinyfish-authenticated`. It automates websites that the user is logged into, and it does so with two TinyFish features: Browser Context Profiles and Vault credentials. According to the TinyFish listing in the Claude marketplace, it is the component to use when a task needs a signed-in session. An authenticated website and an account portal are the listing's examples. If your task has to happen behind a login, `tinyfish-authenticated` is the TinyFish component meant for it.